# Five mistaken beliefs about Claude async tools

Async tools are a stable feature of the Claude Messages API, on supported models such as `claude-fable-5-1`. They let a slow custom tool report that it is running and deliver its outcome in a later message.

**"Every tool call gets exactly one result."** That describes an ordinary call, where the conversation halts until the single result arrives. An async call receives more than one result, which is why the conversation can continue while the tool works.

**"The API holds the request open and times it out."** It does neither. No connection stays open during a wait and no timeout is measured. Running the work, waiting, and sending each result when it's ready are all jobs of your application.

**"I can ask the API which calls are still running."** The API doesn't report that, and it learns a call's state only from the conversation. A call is async when its first result is a `tool_result` block with `status: "running"`, and it is running until its final result is in `messages`. Your code keeps track of the open calls.

**"Async is the better choice for any tool."** It fits tools that take minutes: test runs, builds, jobs on other systems. When a tool returns in seconds, an ordinary result is simpler, since a delayed result usually costs an extra request and a response.

**"Running calls are stored somewhere extra."** Without a message thread, async tools add no storage of their own, and they are eligible for zero data retention (ZDR), with restrictions for Covered Models. Message threads are the exception. A thread isn't ZDR eligible, and its own retention applies to the whole conversation, running calls included.